Diego runs support operations for a bicycle shop chain. An agent draws tools from an outside server, and he wants to check the final settings of one refund tool: is it switched on, and what approval rule applies?

The type to read in the beta Claude Managed Agents API is `BetaManagedAgentsMCPToolConfig`, the resolved configuration for a specific MCP tool (a tool that comes from an MCP server). It has three fields:

- `name`, a string.
- `enabled`, a boolean.
- `permission_policy`, the permission policy for tool execution.

None of the three is marked optional. Diego finds the entry whose `name` matches the refund tool, then reads `enabled` for his first question and `permission_policy` for his second. The counterpart type, `BetaManagedAgentsMCPToolConfigParams`, is the configuration override, where `enabled` and `permission_policy` are optional.